**How to break down `output_tokens` in a Claude API response, in Python**

When Claude uses thinking, meaning reasoning done before the answer, the response's `usage` object lets you separate that reasoning from the rest of the output. This helper works on `usage` parsed as a dictionary:

```python
usage = {
    "input_tokens": 64,
    "output_tokens": 505,
    "output_tokens_details": {"thinking_tokens": 163},
}

billed_output = usage["output_tokens"]                           # 505
thinking = usage["output_tokens_details"]["thinking_tokens"]     # 163
remainder = billed_output - thinking                             # 342
```

1. **Price from `billed_output`.** The 505 tokens are what the response is charged for as output. The 163 thinking tokens sit inside that total, so subtract them to get the rest and never add them on top.
2. **Skip tokenizing the text on screen.** The total contains the full thinking even when little or none of it appears, so a count of visible text won't match. Switching the thinking `display` value alters what you can read and leaves the charge untouched.
3. **Label `remainder` with care.** It isn't necessarily the answer alone. Progress updates land in `output_tokens` at their full length and are excluded from `thinking_tokens`, so they end up in this difference.
4. **Look elsewhere for other model calls.** Compaction summaries, advisor calls, and attempts that came before a server-side fallback are in neither number. Each is an entry in `usage.iterations`, and those entries can't be split this way because they have no thinking count.
5. **Wait when streaming.** Only the final `message_delta` event carries `output_tokens_details`, so run the subtraction after that event.

One more item lies outside the text you wrote: the Claude API adds its own system prompt to support thinking whenever thinking is active.